**Q: Do retries count toward cost in a hill-climbing eval for a Claude app, or only the attempt that got graded?**

Retries count. When an eval runner retries failed cases, those extra attempts should show up in the eval's cost accounting rather than being silently absorbed. Suppose a case takes three attempts and the runner keeps only the last one's `usage` (input, output and cache token counts): two attempts then vanish from the cost figure. That matters in hill-climbing, the loop of changing an app and re-running a fixed eval, because the goal is often lower cost while quality holds. Before using `/claude-api hillclimb`, check whether your runner retries, which attempt's usage it writes, and whether the other attempts are visible in the cost.